**Someone told me Bundles are groups of Slack channels in Claude Tag. Right?**

Not quite. In Claude Tag, a Bundle is a named set of access, such as connectors and repositories. Channels aren't the contents of a Bundle; they are places where it gets attached. The Claude Tag API, which is in beta for Claude Enterprise organizations only, shows those attachments: for each Bundle it lists the Slack channels and workspaces it is attached to, and calls them targets. Targets cover only channels and workspaces, so check claude.ai for a Bundle attached to anything else, such as your Slack defaults. The API also leaves out Bundles that Claude Tag manages itself.